Rafael is building an admin dashboard that shows each network rule right after it is added for Claude's sessions. He wants to gray out the edit button where editing is impossible and display when the rule was made and last changed.

Three fields in the response of Create Bundle Domain, a beta Claude Tag endpoint of the Claude API, supply this. The endpoint returns a Bundle Domain, a rule that allows or blocks requests in the sessions that can use a Bundle. Anthropic's example response includes:

```json
{
  "created_at": "2026-12-01T17:00:00Z",
  "read_only": false,
  "updated_at": "2026-12-01T17:00:00Z"
}
```

`read_only` is true when this API cannot update or delete the Bundle Domain, and here it is `false`. `created_at` is the creation time and `updated_at` is the time of the last change. Both are date-time strings, and in this example they hold the same value.